Suppose a startup script has to learn, at run time, how many tokens each Claude model allows and which features it accepts. Those answers can be queried programmatically on Claude Platform. One response covers all available models and gives four things for each: the token limits `max_input_tokens` and `max_tokens`, the model's family in `line`, and feature support in a `capabilities` object. The call that returns them is `models/list`, the List Models endpoint of the Models API.